**Reference card: five Claude API identifiers from autumn 2025**

A developer who reads Claude API code written in late 2025 may meet the strings below. Each one is a different kind of thing, so they are not interchangeable.

**`structured-outputs-2025-11-13`** is a beta header. It enabled structured outputs, which launched in beta on November 14, 2025 for Claude Sonnet 4.5 and Claude Opus 4.1. The feature guaranteed that responses conformed to a schema, either as JSON outputs for structured data responses or as strict tool use for validated tool inputs. The date in the header is one day earlier than the launch date.

**`skills-2025-10-02`** names the beta under which Agent Skills launched on October 16, 2025. A Skill is an organized folder of instructions, scripts and resources that Claude loads dynamically for a specialized task. Skills required the code execution tool to be enabled.

**`/v1/skills`** is the path of the Skills API endpoints. In the first Agent Skills release, teams uploaded custom Skills there to package domain expertise and organizational workflows. Anthropic-managed prebuilt Skills shipped alongside them for PowerPoint (.pptx), Excel (.xlsx), Word (.docx) and PDF files.

**`clear_thinking_20251015`** identifies thinking block clearing. It was added on October 28, 2025 to context editing, the feature for automatically managing conversation context that had launched in beta a month earlier, and it made the management of thinking blocks automatic.

**`model_context_window_exceeded`** is a stop reason, a value that tells the caller why a response ended. It arrived on September 29, 2025, and it allowed a developer to ask for the maximum possible tokens without working out the input size.